A comic-book shop's inventory tool has a settings file with four blank slots, one per Claude model, so the owner's nephew can try each on photos of covers, some printed in Japanese. He has filled the first slot with the display name "Opus 5.6" and suspects a request needs something else.

The Claude API's `model` field takes a model ID. The current ones are:

- `claude-fable-5-2`: Claude Fable 5.2, the most capable
- `claude-opus-5-6`: Claude Opus 5.6, for complex projects
- `claude-sonnet-5-6`: Claude Sonnet 5.6, for everyday tasks
- `claude-haiku-5-5`: Claude Haiku 5.5, the fastest

Haiku's ID ends in `5-5`, while the Opus and Sonnet IDs end in `5-6`. Every one of the four can join the cover test, since all accept text and images, produce text, are multilingual and support tool use. Organizations using zero data retention should check the data retention requirements before choosing Opus 5.6 or Fable 5.2.